Taking imported chats and projects out of Claude Desktop on Claude for Government is permanent. Messages you wrote in an imported conversation after the import go away with that conversation, and there is no way to reverse the deletion. Check the counts of conversations and projects in the confirmation dialog before you agree. The controls are in **Settings**, on the **Import & export** page, under **Import history**: **Remove** for one import and **Remove all** for the whole list.